**Decision Guide: Will ralph-loop Let the Session Stop?**

In the ralph-loop plugin for Claude Code, the hook script `hooks/stop-hook.sh` decides whether a session may exit. It consults the state file `.claude/ralph-loop.local.md` and answers these questions in order.

**Does the state file exist?** If it does not, no loop is active. The script exits 0 straight away and the session stops.

**Has the iteration limit been reached?** The test is:

```bash
if [[ $MAX_ITERATIONS -gt 0 ]] && [[ $ITERATION -ge $MAX_ITERATIONS ]]; then
```

When it passes, the script prints "🛑 Ralph loop: Max iterations ($MAX_ITERATIONS) reached.", removes the state file and exits 0. A `max_iterations` of 0 means that this limit is never applied.

**Has the completion promise appeared?** The completion promise is the string in the `completion_promise` field, and it is compared only when it is non-empty and not "null". The script finds the transcript through `.transcript_path` in the hook input (read with jq), selects the last `"role":"assistant"` line and joins its text content. Perl then extracts what sits inside the tags:

```bash
PROMISE_TEXT=$(echo "$LAST_OUTPUT" | perl -0777 -pe 's/.*?<promise>(.*?)<\/promise>.*/$1/s; s/^\s+|\s+$//g')
```

An exact match leads to "✅ Ralph loop: Detected completion", deletion of the state file and exit code 0.

**What happens otherwise?** The loop goes on. The script takes the markdown body, meaning the text after the second `---` line, as the next prompt:

```bash
PROMPT_TEXT=$(awk '/^---$/{i++; next} i>=2' "$RALPH_STATE_FILE")
```

It then emits JSON built with `jq -n`, in which `"decision"` is `"block"`, `"reason"` is that prompt text, and `"systemMessage"` is "🔄 Ralph iteration $NEXT_ITERATION". That output blocks the exit and feeds the prompt back.